Eager to show progress, the lead of a school-timetabling agent on Claude Mythos 5.2 proposes flipping the production mismatch switch on day one and repairing the history handling afterwards.

The order runs the other way. In a preserved-thinking migration on the Claude API, where replayed `thinking` blocks must match the conversation that produced them, the production value of `prefix_mismatch_behavior` is the last change and ships as its own diff. First each cause of history edits is fixed. Then the slice, meaning the captured conversations replayed for measurement, must show zero new drops for every cause that was fixed. Only then, and with the owner's explicit approval, is the field set under the header to `"error"` or, as a stopgap, `"drop_block"`. If any measured cause remains unfixed, `"error"` is not allowed in production.